**Q: I've always assumed that if I watch SAM.gov, I'll see every federal opportunity as soon as it exists. Is that right?**

No, at least not according to the grant-rfp-writer skill in Anthropic's Small Business plugin. Its `opportunity_sources.md` reference treats SAM.gov as the central federal contract opportunity system, but it also says several agencies post opportunities outside SAM or ahead of it. Someone watching only SAM.gov could miss those postings or see them late. The reference therefore says agency-specific portals are worth checking directly. It does not suggest monitoring every agency. The advice is limited to the two or three agencies that matter to the organization.